Weeks ago, a senior accountant entered fiat values by hand for several received swap legs. A colleague is now repricing the same date range, and the accountant asks whether those entries will survive. With the tres-asc845-swap-reprice-skill in the TRES Finance plugin for Claude Code, they will not survive a confirmed run. For subtransactions that already have a manual fiat value, shown by `isManualFiatValue == true`, the skill flags them but still overwrites them.

The overwrite happens only after the user has confirmed the batch. Before that point, the preview that Claude presents includes a count of already manually priced subtransactions being overwritten. The colleague therefore sees how many hand-entered values are affected and can withhold confirmation.